A freelance bookkeeper who writes some TypeScript has five small scripts for her inbox: one flags invoices, one archives newsletters, and so on. She starts each by hand and wants one piece of code that finds them all and runs them when mail arrives.

The email-agent demo in Anthropic's claude-agent-sdk-demos repository specifies a TypeScript class for this job, `ListenersManager`, in `ccsdk/listeners-manager.ts`. A listener is a script that exports a `config` and an async `handler` and reacts to an event such as `email_received`. The manager does three things: it loads the listener scripts, builds the context object that each handler receives, and runs handlers when events occur.

```typescript
private listenersDir = join(process.cwd(), "agent/custom_scripts/listeners");
private listeners: Map<string, ListenerModule> = new Map();
```

She puts each script in `agent/custom_scripts/listeners` under the process's working directory and gives it a unique `id`, because the `Map` is keyed by that `id`.